The `access` setting on the state memory store doubles as the dry-run switch in the daily-brief quickstart (anthropics/claude-quickstarts, on Claude Managed Agents). In `deployment.md` it ships as `read_write`. Setting it to `read_only` produces a dry run, in which the agent posts nothing and prints the brief. The entry under `resources` then reads:

```yaml
  - path: ./memory_store_state.yaml
    access: read_only
    instructions: Your state. Bookmarks, ledger, notes, proposals, and run records.
```